Scheduled checks of every end customer's approval are part of offering zero data retention (ZDR) to customers who applied to Anthropic. The reason lies in how the Claude API treats routing mistakes: sending traffic to the ZDR workspace when it belongs in the 30-day retention workspace, or the reverse, raises no error. Calls can go on succeeding after an approval is gone. The platform therefore retrieves each user profile by ID at regular intervals and reads `programs.efs.features.data_retention_exemption.status`.